# Questions and answers on Claude Code 2.1.166 to 2.1.174

**Which release introduced Claude Fable 5?**
Version 2.1.170 did, and Anthropic told users to update to it for access. In Anthropic's description, Claude Fable 5 is a Mythos-class model made safe for general use, whose capabilities exceed those of any model the company had ever made generally available.

**What happens when the primary model is overloaded or unavailable?**
Since 2.1.166, the `fallbackModel` setting holds up to three fallback models, which are tried in order. That release also extended `--fallback-model` to interactive sessions. An unexpected non-retryable error from the API leads to one retry of the turn on the fallback model, while auth, rate-limit, request-size and transport errors still surface at once.

**Does a message from another Claude session count as coming from the user?**
It does not. From 2.1.166, messages relayed through `SendMessage` from other Claude sessions carry no user authority. Receivers refuse permission requests relayed that way, and auto mode blocks them.

**Can lines-of-code telemetry be tied to a model?**
The OTEL (OpenTelemetry) metric `claude_code.lines_of_code.count` gained a `model` attribute in 2.1.172.

**What else changed for plugins and the browser in 2.1.172?**
Browsing a marketplace's plugins in `/plugin` gained a search bar. Claude in Chrome began loading its browser tools in one batched call instead of one call per tool.

**Where can a VS Code user see what usage is attributed to?**
The Account & usage dialog, opened with `/usage`, has shown attribution since 2.1.174. It covers cache misses, long context, subagents and per-skill/agent/plugin/MCP breakdowns, for the last 24h or 7d.